# Lab: make a turn pause and find its token

In this lab you trigger a pause with Resumable Messages (beta) and locate the resumption token, the value that lets Claude continue the same turn in another request.

**1. Get credentials.** On the Claude API, sign in interactively with the CLI, and your requests can take their access token from that sign-in. Other credentials are also possible. On a cloud platform, use its credentials and read its rules for the feature beforehand, because some of them prevent a lost token or a higher cost.

**2. Ask for a long document** with the Python SDK, then test for a resumable pause.

```python
import anthropic

client = anthropic.Anthropic()

with client.beta.messages.stream(
    model="claude-opus-5-6",
    max_tokens=32768,
    messages=[{"role": "user", "content": "Write a 20,000-word guide to SQL indexes."}],
    resumption={"type": "enabled"},
    betas=["resumption-2026-10-08"],
) as stream:
    paused = stream.get_final_message()

resumption = None
if details := paused.stop_details:
    match details.type:
        case "max_tokens" | "server_timeout" | "pause_turn":
            resumption = details.resumption

if resumption and resumption.type == "available":
    print(resumption.token)
```

**3. Inspect the response.** One possible outcome is that `claude-opus-5-6` completes a `thinking` block and then hits the limit partway through a `text` block. In that case `content` has the `thinking` block, `incomplete_content` has the partial text, `stop_reason` and `stop_details.type` both read `"max_tokens"`, and an `available` token is present.

**4. Trace the path.** The printed value came from `stop_details.resumption.token`. The code reached it in three checks: `stop_details` exists, its type is one of three pause types, and the resumption type is `"available"`. A resuming request is sent only when all three pass. The last check is also the loop condition: a client continues to resume while that type is `"available"`.